An environment in Claude Managed Agents (beta) is the sandbox configuration where an agent runs, and it persists until it is archived or deleted. Several sessions can reference one environment, but each session receives its own sandbox instance. Filesystem state is not shared between sessions, so a file that one session writes in its sandbox is not present in another session's sandbox.